For a plugin in the library marketplace of a Claude Enterprise organization, a new version cannot introduce a skill that shares its name with an organization skill. To get past the clash, the uploader gives the plugin's skill a different name, or the organization skill is removed in claude.ai. The Plugins API reports this situation on `POST /v1/organizations/plugins/{plugin_id}/versions` with status `409` and the error code `skill_name_taken`.